Twilio Skills are a component of the Twilio plugin for Claude Code. According to the plugin's listing on the Claude marketplace, they supply procedural knowledge to AI coding agents. The listing spells out what that knowledge consists of in three parts: which APIs to use, in what order to use them, and what to avoid.